A staffing coordinator at a construction firm has a regulator's complaint to answer. She has not shown her proposed reply to a lawyer and is unsure what to bring to that meeting.

For a non-lawyer in this position, the internal-investigation skill in the employment-legal plugin of Anthropic's claude-for-legal repository supplies a brief to take to an attorney. It covers:

- the allegation, the forum and the deadline;
- what the investigation surfaced: findings by allegation, documents reviewed, witnesses interviewed, and whether Upjohn warnings were given;
- unresolved evidentiary threads or credibility contests;
- what the proposed response says and what it implicitly concedes;
- open questions and what is unresolved;
- what could go wrong: privilege waiver, inconsistent factual statements, or a missed affirmative defense.

The skill offers this brief because responding has legal consequences, and it tells Claude to produce no external-response draft without an explicit yes on attorney review.